Between errands, Bashir types "fix tests" into claude.ai/code. His repository has hundreds of tests, and only one login check is broken.

A Claude Code cloud session, where Claude works on a cloned repository on cloud infrastructure, should get a specific task description. Bashir improves his in three ways. He names the file or function involved, so the request becomes "Fix the failing auth test in `tests/test_auth.py`". He pastes the error output from his last run, since he has it. And he states the behavior he expects, such as a valid user being able to log in, in addition to the symptom he sees.

The same applies to tasks that aren't bugs: "Add a README with setup instructions" names exactly what should be produced. He presses Enter to submit the description.